**I expected Claude's redirect to hand the browser an ID token. It only has a code. What's missing?**

A back-end call. In the Sign in with Claude beta, your server trades the code at `https://auth.claude.com/v1/oauth/token`, so the ID token never travels through the browser. In Python:

```python
import os
from pathlib import Path

import httpx

AUTH = "https://auth.claude.com"
CLIENT_ID = "clid_01ABcDeFgHiJkLmNoPqRsTuV"
REDIRECT_URI = "https://app.example.com/claude/callback"
JWT_BEARER = "urn:ietf:params:oauth:client-assertion-type:jwt-bearer"


def client_assertion() -> str:
    return Path(os.environ["CLIENT_ASSERTION_FILE"]).read_text().strip()


def exchange(code: str, stored: dict) -> str:
    response = httpx.post(
        f"{AUTH}/v1/oauth/token",
        json={
            "grant_type": "authorization_code",
            "code": code,
            "code_verifier": stored["code_verifier"],
            "redirect_uri": REDIRECT_URI,
            "client_id": CLIENT_ID,
            "client_assertion_type": JWT_BEARER,
            "client_assertion": client_assertion(),
        },
    )
    response.raise_for_status()
    return response.json()["id_token"]
```

`stored` has the PKCE code verifier saved at the start, and the client assertion is a short-lived JWT from your identity provider. Apps with a client secret send `client_secret` in place of both assertion fields, and public clients omit them. Validate the token before use. Replacing an authentication library's token request with this one might make the library skip security checks.